Before a second warehouse joins, the operations lead of a parts distributor asks whether its quote-drafting tool can take double the Claude API traffic. The developer has daily totals only, and those hide the busiest minute.

The Usage page of the Claude Console (platform.claude.com/spending/api-usage) shows peaks. Besides token and request charts, it has two rate limit charts, each drawn for a given rate limit, such as one model's:

- **Rate Limit - Input Tokens** shows the hourly maximum uncached input tokens per minute and the current input tokens per minute limit.
- **Rate Limit - Output Tokens** shows the hourly maximum output tokens per minute and the current output tokens per minute limit.

The gap between peak and limit is the headroom. Doubling the peak on each chart indicates when the limit would be hit and what limits to request.